Every night a cleanup job at Hana's logistics company removes old agent sessions. Her listener process treats each closed connection as a network fault and keeps reconnecting to sessions that no longer exist.

Claude Managed Agents (beta) on Amazon Bedrock tells the listener when this happens. On the stream at `GET /anthropic/v1/sessions/{session_id}/events/stream`, a deleted session produces a `session.deleted` event (`BetaManagedAgentsSessionDeletedEvent`). It has three fields:

- `type`, with the value `"session.deleted"`
- `id`, a string
- `processed_at`, a date-time string recording when the session was deleted

This event terminates any active event stream, and nothing more is ever emitted for that session. Hana's listener should check for `type` equal to `"session.deleted"`, log `processed_at`, drop the session from its watch list and skip the reconnect.